Plex and Epicor Kinetic are both Tier 3 systems with REST APIs in the Claude for Manufacturing plugin's known-systems registry. Plex, which covers ERP and MES, is cloud-native and so usually straightforward to connect. For Epicor Kinetic the registry records "Tier 2 seen", meaning a candidate to evaluate: a CData community MCP server that needs a paid CData JDBC driver and runs over local `stdio`. It has to be evaluated against the Tier 2 checklist.